**Q: What comes back after I successfully update a service account in the Claude API? I want to know what to parse.**

The Claude API's Update Service Account endpoint (`POST /v1/organizations/service_accounts/{service_account_id}`) returns a `BetaServiceAccount` object, which represents a named non-human identity in your organization. An example 200 response:

```json
{
  "id": "svac_01SDCCSbTxrXDpWc1phhtcfK",
  "archived_at": "2019-12-27T18:11:19.117Z",
  "archived_by_actor_id": "archived_by_actor_id",
  "created_at": "2024-10-30T23:58:27.427722Z",
  "created_by_actor_id": "created_by_actor_id",
  "description": "description",
  "name": "ci-deploy-bot",
  "organization_role": "admin",
  "type": "service_account",
  "updated_at": "2024-10-30T23:58:27.427722Z",
  "updated_by_actor_id": "updated_by_actor_id"
}
```

Here `type` is `"service_account"`, and `id` identifies the account. The example also shows `name`, `description` and `organization_role`, plus a timestamp and an actor ID for each of created, updated and archived.